**Node.js 20.3.0 as the cutoff for Zoom RTMS SDK apps**

Version 20.3.0 is the Node.js threshold that matters for the Zoom RTMS SDK. Running anything older is the cause that the Zoom plugin's RTMS troubleshooting guide gives for a particular crash, and its remedy moves to Node.js 24 and rebuilds the dependencies from scratch:

```bash
nvm install 24
nvm use 24
npm cache clean --force
rm -rf node_modules package-lock.json
npm install
```

These commands upgrade the runtime, wipe the npm cache, remove the installed packages and lockfile, and install again. The crash they address is a segmentation fault.